**I'm new to this, so bear with me. If I connect Zite to Claude, can it actually change how my tables are set up, like adding a field or getting rid of one?**

It has tools for that. The Zite plugin for Claude lists three field tools: `create_field`, `update_field` and `delete_field`, whose names correspond to adding, changing and removing a field. For tables themselves it lists four tools: `get_table_schema`, `create_table`, `update_table` and `delete_table`. The first, `get_table_schema`, is the one named for reading a table's schema, meaning its structure, while the other three create, update or delete a table. Both tables and fields therefore have a create, an update and a delete tool in the Zite plugin.